**Our `except TypeError` around the Python client: still catching anything?**

*Someone wrapped `Anthropic(...)` construction in `except TypeError` to report conflicting auth settings. We're moving the `anthropic` package from v1 to v2.*

Change it to `ValueError`, and expect it to fire in more cases. In v1, the conflict error was a `TypeError`, and it appeared only when two of `credentials`, `config` and `profile` were passed. A key with a token never triggered it:

```python
client = Anthropic(api_key=key, auth_token=token)

# v1: sent `X-Api-Key: <key>` and `Authorization: Bearer <token>`
# v2: raises `ValueError`
```

Version 2 uses Claude API version `2026-10-21`, where the key and the token share the `Authorization` header, so the client accepts one credential only.